# How to use the new terminal controls in Claude Code 2.1.334

These steps cover four additions that Claude Code 2.1.334 made for terminal users.

**Find a model in a long list.** Run `/model`. When the list holds more than 25 models, a search box appears. Type part of a model's name or part of its model ID, because the box matches both. To use `s` or the number keys, press ↓ first.

**See or change the auto-compact size.** Open `/config` and look for the Auto-compact window row. It shows the size that `/autocompact` sets and lets you change it there. In the same version, auto-compact's per-model auto setting changed to near 400K on most current 1M models, and this includes `-p` and SDK runs. That change was rolling out at release, and was already on for people using third-party providers or running with telemetry off.

**Use the desktop command on an Arm PC.** On a Windows computer with an Arm processor, `/desktop` is now available inside a session, and so is this form from the shell:

```powershell
claude --desktop
```

**Leave a mod's full-terminal pane.** The release added `placement: "full"` and an `autoFocus` option on `Client` for mods. With them, a mod's pane can fill the terminal in fullscreen mode, and its `Client` takes keys from the start. The pane keeps the terminal until you press Esc.